# Briefing: The Completion Summary in TRES Finance Onboarding

When every step of the `tres-onboarding` skill has been completed or skipped where appropriate, the skill tells Claude to wrap up with a summary. The skill belongs to the TRES Finance plugin for Claude Code and onboards a new entity in eight steps. Its template reads:

> **Onboarding complete for [Entity Name]!**
>
> Here's what we accomplished:
> - Uploaded X wallets across Y networks
> - Collected on-chain data
> - Validated balances (note any outstanding issues)
> - Reconciled gaps (note status)
> - Configured cost basis strategy: [strategy]
> - Exported and imported Z contacts
> - Set up N rollup rules
>
> The entity is ready to go in TRES Finance.

**Behind the strategy line.** Cost basis is the work of Step 5, where `tres-cost-basis` guides the choice of a strategy if one is needed and starts the calculation. The same skill reports per-asset results and financial issues, and it handles reevaluations, spec-ID rules and related operations as needed. Financial issues that appear there, such as negative balances or missing fiat prices, are something Claude is directed to review during that step.

**Behind the rollup count.** Rollup rules are set up in Step 8, the final step, which calls `tres-rollup-rules`. It helps the user spot wallets with high transaction volume and build daily or monthly rules that merge small sub-transactions, for example gas fees and staking rewards, into cleaner aggregated entries. If no wallets need such rules, Step 8 is skipped.